A product manager chats with his workspace agents through Claude Desktop. He looks through the available tools for something that wipes out old resources or shows stored credentials, finds nothing, and asks his developer whether the project is unfinished.

The gap is intentional. The Managed Agents MCP server (TypeScript) quickstart, in `managed-agents/mcp-server-typescript` of anthropics/claude-quickstarts, deliberately does not expose destructive operations or secrets as tools. Its nine tools are eight that map 1:1 to Managed Agents endpoints, plus `wait_for_idle`.

To see exactly what was left out, the developer opens `skill.md`, which has a table of what is not exposed. The project's CLAUDE.md points to that table in its instructions for adding a tool, so anyone extending `src/tools.ts` is directed to it.